**Questions and answers: what the advisor tool costs**

*What is the advisor tool?*
It is a tool that Anthropic introduced in beta on the Claude Platform on April 9, 2026. It turns the advisor strategy, in which Sonnet or Haiku executes a task and consults Opus for guidance, into a one-line change in an API call.

*How are the tokens billed when two models share a request?*
Each model's tokens are billed at that model's rates. Tokens from the advisor are charged at the advisor model's rates, and tokens from the executor, the model running the task, are charged at the executor model's rates.

*Why would that be cheaper than using Opus for everything?*
Anthropic's reasoning is that the advisor generates only a short plan, typically 400-700 text tokens, while the executor handles the full output at its lower rate. On that basis Anthropic says the overall cost stays well below running the advisor model end-to-end.

*Can the number of consultations be limited?*
Yes. The `max_uses` parameter on the tool caps advisor calls per request. In Anthropic's example tool entry, the cap is three:

```python
{
    "type": "advisor_20260301",
    "name": "advisor",
    "model": "claude-opus-4-6",
    "max_uses": 3,
}
```

*How can a developer see what the advisor consumed?*
The usage block reports advisor tokens separately, which makes it possible to track spend per tier.